**Resume from summary** is an option in a dialog that Claude Code may show when you resume a session. Selecting it continues from a saved background summary, which uses less of your usage limit. The same dialog offers **Don't ask again**. Selecting that also turns off the separate "Resume this conversation?" dialog, the one that estimates what share of your 5-hour limit a saved conversation would use.